A developer at a recipe website is compiling a reference table of the platform features her team uses. One row covers the hosted agent that formats recipe collections. Another covers the add-on that makes the agent revise until a checklist passes. She is unsure whether the two rows need different entries in the HIPAA column.

They take the same entry. The hosted agent is Claude Managed Agents, in beta with the `managed-agents-2026-04-01` header, and it is not eligible for HIPAA. That status covers all Managed Agents sub-features. The revise-until-passing add-on is outcomes, in which a grader scores work against a rubric, so it is not eligible either.

The zero data retention (ZDR) column reads a little differently. Outcomes are not eligible for ZDR, but self-hosted Managed Agents under Legacy ZDR are an exception. The HIPAA status lists no such exception.